**Can better routing really shorten how long a ticket stays open end to end, or does it only speed up the first handoff? We're evaluating Claude for this.**

It can shorten the whole thing. Average handling time measures how long a ticket takes to resolve from start to finish, and efficient routing can reduce it significantly. That makes it a useful success criterion for a Claude ticket routing project, separate from time-to-assignment, which covers only the wait between submission and assignment. For non-critical issues, many organizations try to keep average handling time under 24 hours. That figure applies to non-critical tickets specifically, and benchmarks differ widely by industry and by complexity, so agree with your support team on a threshold suited to your queue.